**`access_type` for new and existing profiles**

`access_type` must be sent as `"access_type": "passthrough"` on a user profile, the record standing for your customer, when Anthropic has limited your organization to billing customers. In that case Linked billing (Claude Platform OAuth, beta) can't bill a profile that lacks the value. There are two ways to set it. A new profile takes it in the create request, next to the name and `reference_id`. A profile that you already have takes it through an update of its `access_type`.